**Troubleshooting scope changes in the local Microsoft 365 connector (Claude Desktop)**

The problems below relate to the Microsoft Graph scopes listed in the `scope` field of the connector's `managedMcpServers` entry.

**The connector has disappeared.** Check the spelling of every scope. The field takes only scopes that the connector can use, and a single unrecognized name causes the whole entry to be rejected when the configuration loads. Open the app's main log: the error there lists the valid names.

**The entry is rejected on some devices only.** Compare app versions. `User.Read.All` and the four OneNote scopes (`Notes.Read`, `Notes.Read.All`, `Notes.ReadWrite`, `Notes.ReadWrite.All`) need Claude Desktop 19.9903.0 or later, and an older version rejects the complete entry when one of them is present. Add these scopes only after every device has updated.

**The token request fails with `AADSTS65001`.** The connector is requesting a scope that lacks admin consent. This affects `ChannelMessage.Read.All`, `OnlineMeetingTranscript.Read.All`, `User.Read.All`, and the OneNote scopes. Microsoft Entra refuses the token request as a whole and does not simply omit the unconsented scope. Admin consent for these scopes belongs in Microsoft Entra before they are listed in `scope`.

**Requests for meeting transcripts return a permission error.** The standard scope `OnlineMeetings.Read` covers the user's online meetings, while transcripts depend on the optional scope `OnlineMeetingTranscript.Read.All`. That scope requires tenant-admin consent, and the permission error continues until it is granted. Have the tenant administrator consent to it, then add it to `scope` alongside the standard scopes that you want to keep.